A newspaper's tooling team runs two pipelines that publish plugins, each with its own key. They keep a shared spreadsheet noting which pipeline changed what, and it is always out of date.

Claude Enterprise already keeps this record. Writes made through the Plugins API appear on the organization's Compliance API Activity Feed, the queryable log of organization events. Each one is attributed to the API key as an `api_actor` that carries the key's `apikey_` ID. The same actor shows up in `created_by` on plugins and versions that key creates, so the team can tell the two pipelines apart in both places.

The feed does not count every request. A write that leaves every field and setting unchanged records nothing, so resending an installation setting's existing value leaves no event.